A compliance officer at a startup has the EU AI Act text in her downloads, the product descriptions on her desktop and the policies somewhere else. She wants Claude to see all three together and leave its output where she can find it.

Claude Cowork uses a working folder for this. She gathers the regulation PDF, the product descriptions and the current policies in one folder on her machine:

```
Regulatory / EU-AI-Act
  eu-ai-act-final-text.pdf
  product-descriptions.docx
  current-privacy-and-ai-policies.pdf
```

In the Claude desktop app she chooses Add folder and selects it. Claude reads its context from that folder and writes the applicability brief and the action table back to it. The brief is therefore written against what the company actually ships, and the action table sits next to the regulation text.